An older Claude Desktop release does not recognize the key name `allowedEgressHosts` and ignores it, so a host allowlist for the Code session network sandbox written under that name would be skipped. Before Claude Desktop 19.28495.0, and when configuring through a Claude apps gateway, the list goes under the key's previous name instead: `coworkEgressAllowedHosts`.